**Interview practice: four questions on effort and cost for Claude API engineers**

**Q1. Free savings are exhausted. Do you test a cheaper model or a lower effort level first?**
A strong answer picks effort, on models that have an effort parameter. Setting `output_config.effort` lower reduces thinking and tool-call depth and leaves the model unchanged. The candidate should propose a sweep: one sample of requests replayed at each level, scored on pass rate and mean cost.

**Q2. Another team swept the same Claude model and found the lower setting sufficient. Can you reuse their result?**
No. An effort curve belongs to one workload on one model. Good candidates add that their own curve also ages, and that they keep the sample and the outcome check so they can sweep again after a migration, a large prompt rewrite or a change in the workload.

**Q3. You are moving the service to a different Claude model. What happens to the effort level you tuned?**
It is not carried across. Each model has its own default effort, and the tokens allocated behind a level can differ between models, so the same label may not mean the same thing. The right move is a new sweep from scratch that begins at the new model's default.

**Q4. Your sweep finished, but the cache meters differ materially between effort settings. How do you read the cost?**
The input side is not comparable across those settings, because caching affected them unequally. The candidate should disclose the difference in the report and base the reading mainly on output-side cost. A weak answer compares total cost without mentioning the cache.